At an energy company with several linked Claude Enterprise organizations, Elif manages the trading division. She tried to borrow a plugin from the engineering division by putting that division's ID into her download request, and received a 404 although her Admin API key has `read:plugins`.

That result follows the rules of the `organization_id` query parameter on the Download Plugin Version Archive endpoint of Anthropic's Plugins API. Reading another child organization is reserved for a `read:org_audit` or `read:compliance_org_data` key created for all of the parent's linked organizations. Any other key, Elif's included, may pass only its own organization's ID, and another organization returns a 404.

A colleague holding such a parent-wide key could fetch the archive. One related rule matters for that colleague: a key with no organization of its own must always pass `organization_id`.